Some medications cannot be withheld from trial participants for ethical reasons, so a protocol needs to name the ones that must be continued. It should also describe background therapy in cases where the study intervention is given on top of standard of care. Both items fall under the required standard of care that the clinical-trial-protocol skill, in Anthropic's GitHub repository anthropics/healthcare, has Claude specify in protocol Section 6.6.